The connection ID is what a Claude Console unlink works from in the beta for signing in with Claude. After opening the app from the OAuth apps page with the Admin role, find the user's `sub` on **User events** and copy their most recent **Connection ID**. Locate the row with that ID on **Overview**, select **Unlink** from the row's menu, and confirm. This permanently ends the sign-in connection, the lasting link to the user's Claude account. If the ID can't be found, ask the user to unlink on claude.ai.